Video, chat, screen share and the command channel are all built the same way in the Windows Zoom Video SDK, according to the partner-built Zoom plugin in Anthropic's knowledge-work-plugins repository. In each case the developer fetches the feature's singleton, writes the delegate callbacks that receive its events, and then subscribes and calls methods. The plugin's SDK Architecture Pattern guide states that the approach works for every feature and condenses it to "Get singleton → Implement delegate → Subscribe & use."